The inpatient coding auditor at a surgical hospital has a quarter's worth of bowel and appendix removals to review. Searching for everyday operation names gets him nowhere, and he wants to see the digestive-tract removal procedures together to judge whether coders chose codes with enough detail.

Reviewing procedures by body system is something the ICD-10 connector in Claude supports. It covers the 2026 ICD-10-PCS set, the 7-character codes for inpatient procedures, which use standardized terms such as "resection" rather than common procedure names. Once ICD-10 Codes is connected from the connectors directory, he asks:

"Find all gastrointestinal resection procedures by body system. Are we coding to the appropriate specificity level?"

The `get_by_body_system` tool retrieves procedure codes by the body system character, usually the second character of the code, with "D" standing for Gastrointestinal. The prefix "0DT" marks gastrointestinal resection procedures, and `search_codes` accepts it as a prefix search.